**`browserExternalPageTools` in Cowork and chat**

`browserExternalPageTools`, a managed setting read by the Claude desktop app, reaches further in Cowork and chat than in the Code tab. With the key set to `"disabled"`, Claude in Cowork and chat can't use its tools on pages in the built-in browser, and that includes localhost pages. In the Code tab, by contrast, local dev server previews keep working with Claude's tools. The Claude Code terminal CLI ignores the key.